**Q: I figured the sample auth tests in Anthropic's agentic coding guide would only check the happy path, since it's a demo. True?**

Not true. The sample authentication test suite in Anthropic's guide "Scaling agentic coding across your organization" tests failures as well as successes. At registration, `test_register_user_duplicate_email`, `test_register_invalid_email_format` and `test_register_weak_password` cover an email that already exists, a malformed address (`"invalid-email"`) and a weak password (`"123"`). At login, `test_login_invalid_credentials` uses an unknown email and `test_login_wrong_password` uses a correct email with the wrong password. For JWT tokens, `test_verify_expired_token` checks an expired token. The success paths are there too: successful registration, successful login, access token generation, verification of a valid token, a password reset request and a successful password reset.